**My Zoom Video SDK bot is going to run on a headless Linux server. I figured the normal system dependencies would cover it and there's nothing extra to set up. Am I right?**

Not quite. The Session Join Pattern guide in the partner-built Zoom plugin (in Anthropic's knowledge-work-plugins repository) has an additional step for headless Linux. It installs the `pulseaudio` package and writes a small configuration file, `~/.config/zoomus.conf`:

```bash
sudo apt install -y pulseaudio
mkdir -p ~/.config
echo "[General]" > ~/.config/zoomus.conf
echo "system.audio.type=default" >> ~/.config/zoomus.conf
```

The resulting file has a `[General]` section with the single line `system.audio.type=default`. The first `echo` uses `>`, so it replaces any existing contents of `zoomus.conf`, and the second uses `>>` to append the audio setting.